**Same capability for everyone in the channel**

Two people who tag @Claude in the same Slack channel get identical capability, because the access comes from the channel's scope and not from either of them. Claude is not standing in for the person who mentioned it; it has an identity of its own there. This is how Claude Tag behaves in channels in its current beta on the Team and Enterprise plans: whoever is speaking, Claude brings the access attached to that channel.